**WooCommerce Customer Support by Chatway: An Overview**

WooCommerce Customer Support by Chatway is a plugin listed in the Claude marketplace on claude.com. Its purpose is to manage WooCommerce customer support and sales inquiries with AI.

The plugin's listing describes several kinds of work. On the diagnostic side, it says the plugin identifies checkout issues, payment failures and lost sales opportunities. On the service side, it says the plugin drafts personalized replies to questions about orders, shipping and refunds, and prioritizes tickets. The listing adds that the plugin generates reports for the user's WordPress developer.

Five channels come together in one shared inbox, according to the listing: website live chat, WhatsApp Business, Instagram DMs, Facebook Messenger and email.

One limit applies to all of this work. The plugin works with Chatway conversations and does not have direct access to live orders.

The package contains one connector and six skills. The connector, named Chatway, connects to `mcp.chatway.app`. Each skill covers one kind of support task:

- `chatway-ai-reply-assistant`
- `chatway-connect-channels`
- `chatway-customer-context`
- `chatway-real-time-events`
- `chatway-smart-routing`
- `chatway-support-insights`

The listing directs readers to https://chatway.app for more information and offers an "Add to Claude" button.